Elena maintains nightly scripts that call Claude Code with nobody watching. One company rule seems to be ignored in those jobs, and she has been deleting lines from the policy one at a time to find the bad one.

She can stop guessing, because Claude Code reports the entries it dropped from managed settings, the policy her organization deploys. There are three places to look. An interactive session opens with a dialog listing the invalid entries. A non-interactive run with `-p`, which is what her scripts use, prints a summary to stderr, so she should check that the jobs capture that stream. For the exact location of each problem she runs the command below, which lists every invalid entry together with its source and field:

```bash
claude doctor
```